To limit Claude to the Asana projects and teams it needs, set the limit in Asana: reserve a seat for Claude and grant that seat access to those projects and teams only. Create the personal access token from this dedicated seat. The approach is the same whichever Asana plan the organization is on, and the resulting token is the credential that the Asana connector in Claude Tag uses.